A developer who generates long technical reports with Claude wants the text produced at a higher rate. He has seen a setting for this mentioned in a colleague's code and wants to apply it correctly in his bulk job.

The setting is `speed`, an optional parameter in the `params` of a Message Batches API request (`POST /v1/messages/batches`). It selects the inference speed mode for that request and takes `"standard"`, `"fast"` or `null`. The value `"fast"` enables high output-tokens-per-second inference, known as fast mode.

```json
"speed": "fast"
```

There is one condition to check first. Some models require the `fast-mode-2026-02-01` beta header when `speed` is `"fast"`, so he needs to find out whether his model is one of them and send that header if so. The batch itself can still take up to 24 hours to complete.